Someone at a larger company who has built a Claude Cowork plugin (a bundle of skills) and wants colleagues to get it has a recommended route: an admin-managed catalog that holds the plugins the company has approved. Whoever owns that catalog publishes the plugin, and it then becomes visible to teammates in their Directory. This catalog is the organization's private marketplace.